To pick the right beta header for a Claude Managed Agents request, ask one thing: is the target a memory store endpoint? If it is not, the Managed Agents feature being called is enabled by `managed-agents-2026-04-01`. If it is, the request takes `agent-memory-2026-07-22` in place of the general header. Sending both as a precaution backfires, since the API answers a memory store request bearing the two headers with a 400 status. Managed Agents is in beta, which is why these headers exist.